A graduate student comparing workplace software for a business-school paper wants to know what kind of company Notion is and where an outside AI model fits into its product. Anthropic's Claude Managed Agents case study on Notion answers both parts. It lists Notion as a large software company located in North America and describes the product as a collaborative AI workspace where teams and agents work together. The people who use it number in the millions and range from individuals to Fortune 100 companies. As for the model's role, Claude powers AI features across Notion, and the case study names three things those features help users do: write, search and automate data entry. For the paper, the student can file Notion under industry "Software," company size "Large" and location "North America," with Claude Managed Agents as the Anthropic product featured.